A release manager at a hardware firm wants firmware changes to depend on the most thorough automated review available, not on just any passing review.

Claude Approvals (public beta, Team and Enterprise plans) has a prebuilt classifier, `claude/code_review`, that tells a rule whether Code Review passed. It answers `pass` when a review finished with no Important finding open. An input is a value that a rule can set for a classifier's run, and a condition sets it in parentheses after the name. This `(input=value)` form reads a run with that input.

Code Review's input is `level`, which is `quick`, `standard`, or `deep`. In the `.claude/approvals.yml` rule whose `paths` match the firmware files, he writes:

```yaml
if: "claude/code_review(level=deep) = pass"
```

The same form works for a custom classifier that defines `inputs` in its `def.yml`, as in `repo/change_risk(rigor=thorough)`.